**Our cloud admin wants a ticket listing exactly what access my self-hosted agent worker needs. It's Managed Agents through Claude Platform on AWS. What goes in the ticket?**

Ask for a credential and a policy. The credential can take either of two forms: IAM authentication with SigV4, which is AWS's request-signing scheme, or an API key from the AWS Console. The policy is the managed policy named `AnthropicSelfHostedEnvironmentAccess`; copy that name into the ticket exactly.

Leave environment keys out of the request. Environment keys generated in the Console do not work against the Claude Platform on AWS endpoint, so a worker configured with one cannot authenticate there. The names are easy to confuse: the AWS Console API key is accepted, and the Console-generated environment key is not.